**Q: New to Claude and staring at a blank page. Is there something that can write a starting prompt for me?**

Yes. The Claude Cookbook includes the metaprompt recipe, a prompt generator notebook meant for developers who don't yet have a first draft prompt. It lives at `misc/metaprompt.ipynb` in the `anthropics/claude-cookbooks` GitHub repository, and you can open it in Google Colab at this address:

https://colab.research.google.com/github/anthropics/claude-cookbooks/blob/main/misc/metaprompt.ipynb

Treat what it generates as the draft you will go on to improve. A first draft is one of three prerequisites for prompt engineering with Claude, alongside clear success criteria and ways to test against them empirically.